**A reviewer agent that keeps running its old prompt**

Consider a lead agent that delegates code review to a saved reviewer agent. The team rewrites the reviewer's system prompt, yet the lead's delegations still go to the earlier definition. In Claude Managed Agents, which is in beta, this is expected: the lead's settings were snapshotted at its creation or update, and every agent it references was fixed to the version resolved then. The name for this rule is pinning. It holds for `subagents.predefined_agents` and equally for `workflows.predefined_agents`, both settings of the `multiagent_20261001` type (not offered on Amazon Bedrock).